Claude Opus 5.6 and Claude Sonnet 5.6 share most of their changes on the Claude API, but data retention is where they part. Using Claude Opus 5.6 requires 30-day data retention. The one exception is an organization that Anthropic has authorized to use this model with zero data retention. Claude Sonnet 5.6 carries no such requirement.